**Which models take mid-conversation system messages on the Claude API?**

*We call the Claude API directly and also use the Anthropic managed Claude Models on Google Cloud. Which models let us add system instructions mid-chat, and is Managed Agents covered?*

Both platforms offer mid-conversation system messages in the Messages API and in Managed Agents, with an identical model list:

- Claude Fable 5.2, Claude Fable 5.1, and Claude Fable 5
- Claude Mythos 5.2, Claude Mythos 5.1, and Claude Mythos 5
- Claude Opus 5.6, Claude Opus 5.5, Claude Opus 5, and Claude Opus 4.8
- Claude Sonnet 5.6 and Claude Sonnet 5.5
- Claude Haiku 5.5

In the Messages API you append a `role: "system"` message to `messages`, and in Managed Agents you send a `system.message` event.